**Q: We ship one multicall binary and want to embed srt's Windows helper CLI in it. How do we point the library at our executable, and how does our dispatcher recognise those calls?**

Set `windows.srtWin.path`. In the Anthropic Sandbox Runtime (srt), that setting is the path to the `srt-win` binary, and it is meant to be set when `srt-win`'s CLI is embedded in a multicall binary like yours.

Once it is set, spawns pass `--srt-win` as `argv[1]`. Your dispatcher can check for that argument and route the call to `srt_win::run_from_args`.

Anyone who is not embedding the CLI can omit the setting. In that case srt resolves the packaged binary at `vendor/srt-win/<arch>/srt-win.exe`.